Each container in an MCP tunnel deployment on Claude Platform, a feature in research preview, has something to prove at runtime. The proxy must present a certificate when Anthropic's back end performs the inner TLS handshake, the second TLS layer inside the tunnel, and a CA registered on the tunnel must have signed it. The cloudflared connector must authenticate its outbound connection. Whether supplied programmatically or by hand, the credentials for these roles are the server certificate and the tunnel token.